# What the `/ship` command does in Claude Code

`/ship` is a command that you type in a Claude Code session to move a finished change toward merging. When your branch has no pull request yet, the command opens one. Claude then reviews the change and works on the feedback and failing checks that follow, which helps get the pull request ready to merge.

Four code hosts are supported: GitHub, GitLab, Bitbucket, and Azure DevOps. GitLab's own name for a pull request is a merge request. You can set the command up on a public host or on a server that your company runs.

## The four steps

1. **Pull request.** `/ship` can commit your work, push your branch, and open the pull request. It acts as you when it does so.
2. **Review.** Claude examines the change with the `/code-review` command.
3. **Watch.** Claude keeps checking the pull request from your Claude Code session and pushes fixes to your branch.
4. **Merge.** You merge the pull request yourself once it is ready.

## What a watch covers

"Watch" is the term for Claude's ongoing work in the third step. Four kinds of input give it something to do:

- checks that fail
- merge conflicts
- comments from reviewers
- findings from Claude's own review

The related `/steward` command also runs a watch, but it skips the review and is meant for a pull request that is already open. Because a watch works from your session and pushes to your branch, run one only where you trust everyone who can merge to the base branch or push to your branch. Any of those people can run programs on your computer with your credentials.